**Tunnel pods losing their connections the moment a change is deployed**

Pods that are already serving a Claude Enterprise MCP tunnel on Kubernetes can lose their connections right after a deploy, before the rollout has been checked at all. A wrong egress rule produces this result, because certain values take effect on the running pods immediately. The values that behave this way are the egress policy and every other `networkPolicy` value. Any change touching them must be checked before it is deployed.